Tidy by nature, Tomás is packaging his first Claude Code plugin for a documentation team. He has created the hidden folder for the plugin's settings and is about to move his skills, commands and hooks into it so that everything sits together.

That arrangement is wrong. The manifest, the JSON file that describes a Claude Code plugin, is saved at `.claude-plugin/plugin.json` under the plugin root, which is the plugin's top-level directory. Every other plugin file belongs at the plugin root and not inside `.claude-plugin/`. The rule covers `skills/`, `commands/` and `hooks/` as well.

For a plugin directory called `docs-helper`, the paths come out as follows:

```text
docs-helper/.claude-plugin/plugin.json
docs-helper/skills/
docs-helper/commands/
docs-helper/hooks/
```

Tomás should leave the three component directories beside `.claude-plugin/`, with only `plugin.json` inside it.